Keeping the audio panel open or preventing overlays on shared content in a full-page Zoom meeting requires turning on `audioPanelAlwaysOpen` or `showPureSharingContent`, because both start as false. By contrast, the settings for the meeting number and topic (`showMeetingHeader`), the video tile header (`videoHeader`), the footer (`isLockBottom`), draggable video tiles (`videoDrag`) and browser URL sharing (`screenShare`) start as true. In Client View of the Zoom Meeting SDK for Web, these seven booleans are passed to `ZoomMtg.init()`.